**Customizing Google authentication in the TypeScript Vertex package**

Developers who need control over how Anthropic's TypeScript package for Google Vertex authenticates have two releases to know. Overriding Google auth became possible on 2024-03-19, in version 0.3.0 of the Anthropic TypeScript Vertex SDK. More flexible authentication followed on 2025-07-03, when version 0.12.0 added support for an interface called `AuthClient`.